The API keys page in the Claude Console is where users go to view or create their own API keys. It serves a different purpose from Retrieve API Key (`GET /v1/organizations/api_keys/{api_key_id}`), the Admin API endpoint in the Claude API's beta organization API. That endpoint is intended for programmatic key management, requires an Admin API key, and never returns a key's secret value.